An office manager uses a Cowork task in Claude Desktop to work through her company's private ordering site while she watches. She had added the site to Allowed sites. After an update, Claude stops asking before each step, and she reports it to IT.

The change came with Claude Desktop v18.35363.2 (2026-12-04) and concerns `builtinBrowserEnabled`, the managed key for the built-in browser. In a Cowork task that a person attends, Claude no longer asked at each step on a private site that the person had added to Allowed sites.

If IT prefers the step-by-step prompts, the administrator sets `mcpPersistentAlwaysAllowEnabled` to `false`. That value has a wider effect, because it also ends saved approvals in Chat and Cowork. The administrator weighs that loss before changing the key.